**Q: Lead Follow-Up for GoHighLevel: what does it connect to?**

It connects to `mcp.makebox.ai`. The Lead Follow-Up for GoHighLevel plugin, which MakeBox offers in the Claude marketplace, includes one connector, and that connector is named Makebox Ghl. The marketplace listing shows it under "What's included" with the note that it connects to mcp.makebox.ai. Makebox Ghl is listed separately from the plugin's six skills, which cover tasks such as finding leads who are waiting for an answer and writing follow-up messages for approval.